# Questions and answers: replying to tool calls made from code

These answers cover programmatic tool calling on the Claude API, where Claude's code, running in a code execution container, calls tools that your application implements. The feature needs code execution version `code_execution_20260120` or later. Claude Haiku 4.5 accepts that tool version but doesn't support the feature.

**How do I know that a response is waiting for me?**
Look at two fields: `stop_reason`, and the `caller` on each `tool_use` block. A paused response has `stop_reason: "tool_use"` and a `tool_use` block whose `caller` names a code execution version:

```json
"caller": {
  "type": "code_execution_20260120",
  "tool_id": "srvtoolu_abc123"
}
```

A traditional call shows `"caller": { "type": "direct" }` instead.

**The response holds three programmatic calls. Can I answer them one request at a time?**
No. Run all three and return a `tool_result` for each pending call, together in a single user message.

**May I add a sentence of explanation next to the results?**
Not in that message. A user message that answers pending programmatic calls can hold `tool_result` blocks and nothing else, so a `text` block doesn't belong there.

**What happens once my results arrive?**
The code continues from the point where it stopped and works with what you sent. The response then takes one of two forms. The code may pause again with further programmatic `tool_use` blocks, or the code execution may complete so that Claude carries on with the turn.

**How many times will I have to reply?**
Once for every pause. Check `stop_reason` and `caller` on each continuation response, not only on the first one, and send another results message whenever the check shows pending programmatic calls. Each of those requests also includes the conversation history, the `container` ID and the original `tools` array.